`/tmp/earnings-preview/kensho-findings.txt` is the file where the S&P Global plugin's `earnings-preview-single` skill (anthropics/financial-services repository) has Claude store Kensho Grounding `search` results. Claude appends to it immediately after each search instead of waiting until all searches are done. An entry records the query, the date run and a category; each finding has an excerpt, a source URL and a publication name, with the date if available.

```
=== SEARCH: "[query used]" ===
DATE_RUN: [today's date]
CATEGORY: [estimates|analyst_ratings|risks|news|sector]

FINDING_1: [key finding or excerpt]
URL_1: [source URL from search result]
SOURCE_1: [publication name, date if available]
```